# Decision guide: subagents, skills, agent teams, or a workflow in Claude Code

Claude Code has four mechanisms that can each run a multi-step task. The way to tell them apart is to ask who holds the plan.

**Choose subagents** for a few delegated tasks per turn. A subagent is a worker that Claude spawns, and Claude decides turn by turn what runs next. The part you can repeat is the worker definition. An interruption restarts the turn.

**Choose a skill** when the instructions are the thing worth reusing. A skill is a set of instructions that Claude follows, so Claude still decides the next step, guided by the prompt. Skills work at the same scale as subagents, and interrupting one also restarts the turn.

**Choose an agent team** for a handful of long-running peers. A team consists of a lead agent supervising peer sessions, and the lead agent decides turn by turn. The team definition is what repeats. After an interruption, the teammates keep running.

**Choose a dynamic workflow** when the job takes dozens to hundreds of agents in one run. A workflow is a script that the runtime executes, and the script decides what runs next. The orchestration itself is repeatable, and an interrupted run is resumable in the same session.

| Requirement | Fit |
| :- | :- |
| Reuse a worker definition | Subagents |
| Reuse instructions | Skills |
| Reuse a team definition | Agent teams |
| Reuse the orchestration | Workflows |

Dynamic workflows are offered on all paid plans, with Anthropic API access, and on Amazon Bedrock, Google Cloud's Agent Platform, and Microsoft Foundry. Pro users enable them from the Dynamic workflows row in `/config`.